Suppose an engineer wants to see how each Claude model's token consumption moved from one day to the next. The read needs daily buckets (`time_bucket_width=1d`), a split by model (`group_by[]=model`), `starting_at` and `ending_at` values that fall on UTC midnights, and `limit=1000`. An engineer who needs only one total per model for the period drops the bucket width. Both versions go to the same Usage and Cost Analytics API endpoint, which requires an organization credential:

```
GET /v1/organizations/analytics/usage
```